**An early response in my turn returned a `container` object, and later the turn stopped with `pause_turn`. What must the resume request carry?**

Send the resumption token and the latest container ID. On a Claude API request with Resumable Messages enabled (beta, header `resumption-2026-10-08`), a `pause_turn` response from server tools has `stop_details.resumption` and contains no incomplete block. When you resume it with its token, the API runs each server tool call that has no result yet, apart from skipped calls.

The container rule covers the whole turn. If any of its responses returned a `container` object, every resuming request needs the latest container ID. A response with no token can't be resumed this way and falls under the separate no-token handling.